**Q: I'm new to this. What does Wondr Health's Wonda do during those first 10 minutes with a participant?**

Wonda, the Claude-powered coach for Wondr Health's weight management program, starts by collecting the participant's "My Why." It then guides goal setting and answers questions with material grounded in Wondr's curriculum. That grounding comes from a retrieval augmented generation (RAG) pipeline, which draws on the program's actual content for Claude's answers. Across the conversation, Wonda begins building the kind of trust that leads the participant on to a human coach. The team at Blank Metal, the firm that built it with Wondr, describes it as "not a generic chatbot, but a purpose-built coaching presence."